`runRenderingContext()` is the Zoom Apps SDK method that starts immersive mode, in which an app's custom layout replaces the standard gallery view. The Zoom plugin's Immersive Experiences guide calls it with `view: 'immersive'` once the SDK is configured, then reads the participants:

```javascript
// Start immersive mode
await zoomSdk.runRenderingContext({ view: 'immersive' });

// Get participants and layout them
const { participants } = await zoomSdk.getMeetingParticipants();
```

After these two calls, the app positions the participants with `drawParticipant()`. Here `zoomSdk` is imported from `@zoom/appssdk`.